**Passing Claude a file the user doesn't vouch for**

Suppose your application needs Claude Haiku 5.5 to read a file, and your user would be surprised if Claude trusted its contents. Don't place that file in the system prompt or in ordinary message text. In a conversation under preserved thinking, where Claude builds on reasoning from thinking blocks you send back, the only place for such a file is a `tool_result` block.